Private-offer discounts on Claude Platform on AWS work in one direction: they cover usage from the acceptance of the offer onward and can't be applied retroactively to anything incurred earlier. This matters for an organization that already holds a private offer for Amazon Bedrock. Such a customer should get in touch with their Anthropic or AWS account representative first, before getting started with Claude Platform on AWS, so that the discounts end up applied correctly.